A developer's project-scaffolding agent is supposed to stop and ask the user which of several setups they prefer. In his app the question tool is never available, although a colleague's prototype has it. The difference is that his app restricts the agent to a short list of built-in tools.

The Claude Agent SDK for TypeScript added support for the AskUserQuestion tool in version 0.1.71. There is one condition: an app that uses the `tools` option, which sets the exact built-in tools the agent can use, has to name the tool in that list to enable it. His list held only `'Bash'`, `'Read'` and `'Edit'`, so he adds a fourth entry:

```ts
tools: ['Bash', 'Read', 'Edit', 'AskUserQuestion']
```

He also confirms that the installed SDK is 0.1.71 or later.